To keep cost steady while an agent's tool catalog grows, split the tools into two groups. The 3 to 5 that get the most use stay loaded, so Claude can call them without searching. The remainder should load only on demand. On an earlier Claude model, Anthropic found that on-demand loading held a run at $0.56 across every catalog size it tried, up to 502 tools. On the Claude API, you get this behavior by marking the extra tools `defer_loading` and putting them behind tool search.